**Q: Our team lives in Google Sheets. My understanding is that the corporate-legal tabular-review skill can deliver there, and that I'd get a CSV regardless. Correct?**

Correct on both points. The tabular-review skill in Anthropic's claude-for-legal repository tells Claude to ask whether the team works in Excel (`.xlsx`) or Google Sheets, so you can answer Google Sheets when the output is confirmed at the start of the review. Whichever you choose, CSV and markdown are always written as fallbacks. You also control the destination: the skill says output goes to the deal folder, to Drive, or wherever the user says. The format can be set up front with the `--output <xlsx|gsheets|csv>` option, and Claude is told to ask if it is omitted.